**Claude Mythos Preview accepts `thinking.type: "enabled"`, so can I use it in a zero-token request there?**

No. Two separate rules apply on the Claude API. The first concerns models: `thinking.type: "enabled"`, the extended thinking setting, is accepted only by Claude Mythos Preview and by Claude 4.6 and earlier models. The second concerns the request: that setting cannot be combined with `max_tokens: 0`, the value used to pre-warm the prompt cache, and the pair returns `invalid_request_error`.

Being on the supported list satisfies only the first rule. Your ordinary Claude Mythos Preview calls can use extended thinking, but a `max_tokens: 0` pre-warm has to leave it out, which means the pre-warm can't match those calls' thinking configuration.